A developer at an event ticketing company is writing a runbook for shutting off the containers that link Claude to internal seating tools. It must cover planned retirement and emergencies, on a Kubernetes cluster and on a smaller test host.

For MCP tunnels on Claude Platform, in research preview, stopping the tunnel stack is the first step in both cases. A Helm deployment uses one command for either situation:

```bash
helm uninstall mcp-tunnel -n mcp-tunnel
```

Docker Compose has two variants. A normal teardown runs:

```bash
docker compose down
```

When the tunnel token, TLS keys or proxy host may be compromised, the command gains a zero timeout:

```bash
docker compose down --timeout 0
```

The runbook thus needs a single Helm entry and two Compose entries, one labeled for decommissioning and one for a suspected breach.